**`additionalModelRequestFields` and user profiles in `Converse`**

`additionalModelRequestFields` is the object in an Amazon Bedrock `Converse` request body that holds `user_profile_id`, the ID that attributes a Claude request to an end customer. This fragment omits the rest of the body:

```json
{
  "additionalModelRequestFields": {
    "user_profile_id": "uprof_011CZkZCu8hGbp5mYRQgUmz9"
  }
}
```

`InvokeModel` is handled differently. In that call, `user_profile_id` belongs at the top level of the body and isn't wrapped in another object.